AutoFix is an AI system at etoro that picks up bugs in the company's new mobile app and resolves them unattended, according to Anthropic's etoro case study. The app it works on is the replacement that etoro, a social trading and investing platform, rebuilt on a React Native stack in 2026. AutoFix is described together with AutoBuilder, which takes a Jira ticket to a shipped feature.